**Q: I'm new to this. A connector in Claude for Outlook says the server "refused the credentials it was sent (HTTP 401)". Did I type my password wrong somewhere?**

No, your own sign-in wasn't part of that attempt. In the Claude for M365 add-ins deployed through Amazon Bedrock, Google Cloud Vertex AI, Microsoft Foundry or an LLM gateway, this message means the add-in tried to connect to the connector's MCP server without a user sign-in, and the server answered with status `401`.

The fix lies in the connector's configuration, so pass the message to your admin. The steps depend on whether the server is listed in `mcp_servers` or comes from the Enterprise Admin Console. Either way, the admin checks the configured headers or turns on OAuth sign-in for users.